**`with_server.py` with multiple servers**

`with_server.py` in Anthropic's webapp-testing skill supports multiple servers by repeating the `--server` and `--port` pair, once for each server. The skill's example starts a backend on port 3000 and a frontend on port 5173, then gives the automation command after `--`:

```bash
python scripts/with_server.py \
  --server "cd backend && python server.py" --port 3000 \
  --server "cd frontend && npm run dev" --port 5173 \
  -- python your_automation.py
```